The Code Review plugin, listed in the Claude marketplace on claude.com, is started with a single command, which can be run on any pull request (PR) branch:

```
/code-review
```

The command launches the full automated review. The system analyzes the changes, scores the potential issues that it finds, and posts actionable feedback directly to GitHub.